The `tool.accept_decision` attribute on a Claude for M365 `agent.tool_execution` span records whether approval was required when a tool started. For six tools its value follows the permission mode. `execute_office_js`, `store_blob`, `present_draft_email`, `present_draft_event`, `set_appointment_recurrence` and `update_writing_style` are usually recorded as `deferred` in "Ask before edits" and "Accept all edits" mode, and usually as `auto_accept` in "Skip all permissions" mode. `deferred` does not mean that anything changed, since a read-only script gets it too. These spans reach custom OpenTelemetry collectors in Claude Enterprise and direct-provider deployments.